**Q: Two Claude Code commands are missing for me: `/voice` and `/peers`. I log in with an API key. Is it the same cause for both?**

The causes are different.

`/voice` requires a claude.ai account. Voice dictation is one of the features that an Anthropic Console API key or a third-party provider can't reach, so your API key login explains that one.

`/peers` is an alias of `/list-agents`, and both names are available only in sessions where cross-session messaging is enabled. Your API key doesn't rule it out: cross-session messaging is available on the Anthropic Console, limited to the same machine. On macOS and Linux, including Linux inside WSL 2, it requires Claude Code v2.1.224 or later.